# Design note: organizing vaults for `wag` credentials

In Claude Managed Agents, a vault holds credentials that sessions reference. Workload authorization grants (WAG, beta) add the `wag` credential type, which lets an agent call an MCP server as itself. This note explains when to share a vault and when to split.

**Several agents can share a vault.** A `wag` credential names the server to call and says nothing about the caller. Anthropic obtains a distinct access token for each agent on each credential, and that agent's sessions using the credential all share it. An inline agent or an outcome evaluation uses the token belonging to the session's agent.

**Several accounts need separate vaults.** An authorization server commonly serves many accounts, while your issuer, the URL identifying your organization in grants, stays the same across all of yours. Setting `aud_tenant` (short for "audience tenant") to an account's identifier lets the authorization server, which is the grant's audience, issue the token for the right account. For two accounts behind one MCP server URL, create a vault for each. In the Python SDK:

```python
prod_vault = client.beta.vaults.create(display_name="acme-prod")
sandbox_vault = client.beta.vaults.create(display_name="acme-sandbox")
print(prod_vault.id, sandbox_vault.id)
```

Add one `wag` credential to each vault, with `aud_tenant` set to `acme-prod` in the first and `acme-sandbox` in the second. Since a session uses a single credential for any server URL, give it only the vault for the intended account.

**Confirm the layout with a live call.** Send a session a message that requires one of the server's tools, approve the call if approval is required, and find the `agent.mcp_tool_result` event with the output. Where the server has logs or a dashboard, check that it attributes the call to the expected agent.